**What the Notion plugin for Claude Code can do**

The Notion plugin for Claude Code supports five kinds of work on a Notion workspace. Users can search across the entire workspace, retrieve pages and databases, create new documents, update existing content, and manage database rows. All five happen without leaving the development environment, because the plugin brings the workspace directly into Claude Code.